A translation agency keeps one long session open for a book project, and the lead agent starts a new helper for each chapter. The book has 40 chapters. The developer assumes that helpers stop counting toward any cap once they finish and sit idle.

They still count. A Claude Managed Agents multiagent session (beta) allows at most 25 child threads, idle ones included. A thread is the isolated event stream, with its own conversation history, in which a subagent runs. A long session that needs more must archive its finished threads.

For this book, the agency archives the threads of completed chapters as the work proceeds. Threads are also persistent, so the coordinator, the agent that delegates, can send a follow-up to a subagent it called earlier. That subagent retains its prior turns, which suits revisions to a chapter it already translated.